**I ran `ant auth login`, but Terraform seems to use other credentials. Why?**

*I expected my fresh login to win over everything else. I do have an API key exported in my shell from earlier work, if that's relevant.*

That exported key is the cause. At a terminal, the Anthropic Terraform provider (beta) uses the profile that `ant auth login` saves, a profile being a named configuration file holding your login. However, an exported `ANTHROPIC_API_KEY` or `ANTHROPIC_AUTH_TOKEN` overrides the login. Either variable alone is enough to do so.

Remove whichever one your shell exports with `unset`:

```bash
unset ANTHROPIC_API_KEY
unset ANTHROPIC_AUTH_TOKEN
```

Once neither variable is exported, it no longer stands in the way of your saved profile, and you can run `terraform plan` again.